Because the `srt-sandbox` account starts with no inherent rights on the calling user's files, Anthropic Sandbox Runtime (srt) on Windows grants access by adding to a path's permissions, without rewriting or replacing its security descriptor. At `initialize()` it writes explicit access control entries (ACEs) that are additive and inherit downward: entries for the sandbox account, and, on `allowWrite` roots, for the sandbox group and an identifier belonging to that root. The mechanism that enforces them is NTFS discretionary ACLs.